**What kinds of things can a skill give Claude?**

Four kinds, according to the skill-development skill in Anthropic's plugin-dev toolkit for Claude Code plugins. The first is specialized workflows, meaning multi-step procedures for specific domains. The second is tool integrations, which are instructions for working with specific file formats or APIs. Third comes domain expertise, such as company-specific knowledge, schemas and business logic. The fourth is bundled resources, which are scripts, references and assets for complex and repetitive tasks.